**A workspace ID I've never seen in reports showed up after migrating, and my "default" line dropped to zero. Related?**

Very likely. The legacy Usage and Cost API marked the default workspace with `workspace_id: null`, while the beta Usage and Cost Analytics API returns the default workspace's real `workspace_id`. If your report builds its "default" line from null values, that usage now sits under the unfamiliar ID. Confirm the ID with the List Workspaces endpoint or the Claude Console, then map it in your code.

One exception matters. For a Claude Enterprise integration that authenticates with an Analytics API key, this change doesn't apply: the API returns `null` for both `workspace_id` and `api_key_id`, so a null there doesn't identify the default workspace.